**Assembling the tool list: what can sit beside async tools?**

Before filling `tools` in a Claude Messages API request that uses async tools, go through each candidate below. Async calls keep running across turns and answer with running results (still in progress) and late results (delivered later). The wait tool is what Claude calls to wait for them.

| Candidate | Decision |
| --- | --- |
| Server tools, the MCP connector, programmatic tool calling | Include them if needed, with the limit that their calls can't be async. |
| Advisor tool | Include it, but verify its `model`. With the wait tool, a running result or a late result in the request, a model that lacks async tool support causes a 400 error. |
| A tool added or withdrawn later | Mid-conversation tool changes are supported. |
| A forced tool choice | It works where the model and the thinking setting permit forcing. The wait tool can be the one picked. |

Three features that surround the request need a check as well. Message threads are supported with limits, and so is server-side fallback. Inference hooks are open only to Claude Enterprise organizations.

Once the list is settled, measure it with token counting, which follows the same rules as a Messages request. Expect the total to reflect more than the text you wrote: it includes the wait tool, the text that the API adds to results, and any call that Claude still receives after a compaction summary.